Revising a deck built with an Agent Skill such as `pptx` is a second Messages API request that repeats the history in order: original prompt, Claude's response, revision request. The code execution tool from the first call is declared again, since skills need it. In the Anthropic Go SDK, the middle entry comes from `response.ToParam()`, which converts a `Message` response into a `MessageParam`.

```go
history := []anthropic.MessageParam{
    anthropic.NewUserMessage(anthropic.NewTextBlock("Create a 3-slide presentation on tide pools")),
    response.ToParam(),
    anthropic.NewUserMessage(anthropic.NewTextBlock("Add a fourth slide")),
}
tools := []anthropic.ToolUnionParam{
    {OfCodeExecutionTool20260521: &anthropic.CodeExecutionTool20260521Param{}},
}
```